The current Claude lineup has three models besides Claude Opus 5.6, each with a 1M-token context window and 128K max output. Claude Fable 5.2 costs $8 / $40 per million input / output tokens and has a June 2026 reliable knowledge cutoff. Claude Sonnet 5.6 costs $2 / $10 with an October 2026 cutoff. Claude Haiku 5.5 starts from $0.10 / $0.50 with a June 2026 cutoff. All three use adaptive thinking, where the model decides how much to think, and it is always on in Claude Fable 5.2 and Claude Sonnet 5.6.